A car-rental company's developer upgrades a fleet-scheduling agent by sending just the new team type, expecting the rest of the old settings to be merged in. He also expects this morning's open sessions to pick up the change.

Neither happens in Claude Managed Agents (beta). When the `type` of the `multiagent` block changes, for example from `coordinator` to `multiagent_20261001`, the whole block is replaced. Every member left out takes its default, and both `workflows` and `subagents.inline_agents` (agents the lead defines itself) default to enabled. The complete block therefore goes into a single `agents.update()`:

```python
multiagent = {
    "type": "multiagent_20261001",
    "subagents": {"type": "enabled", "predefined_agents": [dispatcher.id],
                  "inline_agents": {"type": "disabled"}},
    "workflows": {"type": "disabled"},
}
```

Sessions that existed before the update continue with the old block, so he checks the result in a newly created session.